`ErrSessionMemoryNoToken` is the Go error for a failure that a self-hosted Claude Managed Agents (beta) worker logs as `the work item carried no sessions token`. The work item fails because its per-session `secret` (`Secret` in Go and C#) never reached the worker. Either your code did not forward it, or memory stores on self-hosted sandboxes are not enabled for your organization. Forward the secret. Contact support if the message persists on a worker that polls and runs sessions in one process.